**Q: Once a worker in /math-proof:siege hands in a full proof, does the judge keep sending out big waves?**

Usually not. In the math-proof plugin's siege skill, a complete written proof or refutation of the [GOAL] claim shrinks the wave to the verify queries the audit rule requires plus at most 2 others. Those extras serve the final proof document: a corollary's full write-up, the proof of a lemma that was only cited, or an independent second proof. The exception is a step where the judge raises the goal to a more significant statement. Then the wave keeps its size: verify queries for the proved chain still go out, and the rest, up to the cap, targets the new OPEN [GOAL] line.